# Worked example: driving a Claude Code session with the mouse

Priya runs Claude Code v2.1.280 in a short terminal window and has switched on fullscreen rendering, the research-preview mode, with `/tui fullscreen`. While Claude streams a reply, she notices that the input box stays at the bottom instead of shifting, which tells her fullscreen is active. Her session is long, but memory holds steady because only the messages on screen are kept in the render tree.

Drafting her next prompt, she spots a typo in the middle and clicks on it, placing the cursor there. She types `@`, and the file list appears; rows highlight as her pointer passes over them, and she clicks one to accept it. The `/` command list accepts clicks the same way.

Next she opens `/model`. The window is too short to show every entry, so she rests the pointer over the options and turns the wheel to scroll, a behavior that needs v2.1.280 or later. Her first click on an option doesn't choose it, so she clicks again; the keyboard would also have worked. When a permission prompt appears later, she answers it by clicking an option.

A multi-select menu works slightly differently. Each click toggles an option on or off, and nothing is confirmed until she clicks the submit button. To give her own answer, she clicks the free-text row and types.

Finally she opens `/config`, scrolls the settings with the wheel, and clicks a setting's value to change it. Both actions in that panel require v2.1.271 or later.